The advisor tool's own `max_tokens` field, optional in the Claude API tool definition (beta), is a per-call bound on everything the advisor model outputs. Thinking counts toward it along with text. The advisor, the model consulted for planning by the request's executor model, is made aware of the limit: the server emits a remaining-tokens budget block in the advisor's prompt so that it shapes its output toward the cap.

```json
{
  "type": "advisor_20260301",
  "name": "advisor",
  "model": "claude-opus-5-5",
  "max_tokens": 2500
}
```